**Exporting traces from Claude Desktop**

Trace export became configurable in Claude Desktop with the release dated 2026-07-16, v1.22209.0, where the option carried a beta label. The setting takes `true` or `false`. Administrators who write JSON, whether in a local file or for bootstrap remote configuration, place it in the `otlp` group:

```json
{ "otlp": { "tracesEnabled": false } }
```

For device management (MDM) deployments that use a plist or the registry, the group and the field are joined into one key name, `otlpTracesEnabled`.